# Which request form lists agent versions on your platform?

List Agent Versions, a beta endpoint for Managed Agents, returns the versions of one agent. Anthropic's example calls cover the Claude API, Claude Platform on AWS, and Google Cloud (Anthropic managed). All three send `anthropic-version: 2026-10-21` and `anthropic-beta: managed-agents-2026-04-01`. They differ in the URL, the credentials and the place of the workspace ID.

| Platform | Authentication | Workspace ID in the example |
|---|---|---|
| Claude API | Bearer API key | Not sent |
| Claude Platform on AWS | SigV4 signing plus session token | Header |
| Google Cloud (Anthropic managed) | Bearer token from `gcloud` | URL path |

**If you use the Claude API,** call `https://api.anthropic.com/v1/agents/$AGENT_ID/versions` with `Authorization: Bearer $ANTHROPIC_API_KEY`.

**If you use Claude Platform on AWS,** let curl sign the request for your region:

```bash
curl https://aws-external-anthropic.$AWS_REGION.api.aws/v1/agents/$AGENT_ID/versions \
    -H 'anthropic-version: 2026-10-21' \
    -H 'anthropic-beta: managed-agents-2026-04-01' \
    --aws-sigv4 "aws:amz:$AWS_REGION:aws-external-anthropic" \
    --user "$AWS_ACCESS_KEY_ID:$AWS_SECRET_ACCESS_KEY" \
    -H "x-amz-security-token: $AWS_SESSION_TOKEN" \
    -H "anthropic-workspace-id: $ANTHROPIC_AWS_WORKSPACE_ID"
```

**If you use Google Cloud (Anthropic managed),** write the project and the workspace ID into the path:

```bash
curl https://claude.googleapis.com/v1/projects/$ANTHROPIC_GOOGLE_CLOUD_PROJECT/locations/global/workspaces/$ANTHROPIC_GOOGLE_CLOUD_WORKSPACE_ID/invoke/v1/agents/$AGENT_ID/versions \
    -H 'anthropic-version: 2026-10-21' \
    -H 'anthropic-beta: managed-agents-2026-04-01' \
    -H "Authorization: Bearer $(gcloud auth application-default print-access-token)"
```

The endpoint's definition names three headers and marks each one optional: `anthropic-version` takes a string, `anthropic-beta` takes an array of AnthropicBeta values, and `anthropic-workspace-id` takes a string. Of the three example calls, only the AWS one sends `anthropic-workspace-id`.